Imani administers Claude for a manufacturer with engineers, sales staff and plant supervisors. She keeps a spreadsheet of which department should get which features, and the four built-in roles (User, Admin, Owner and Primary Owner) don't map onto it.

Custom roles fit her case, provided the company is on a Claude Enterprise plan, the only plan that supports them. They control feature access at the group level, so Imani can assign a custom role to each department's group.

She should keep one rule in mind while doing it. A member whose role is set to "Custom" has no default permissions at all. That member's access is determined entirely by the custom roles assigned to their groups. A supervisor switched to "Custom" therefore has no built-in permissions to fall back on and gets only what the groups' custom roles grant.